Restructuring MCP's contributor ladder requires a community comment period on top of three steps: sponsorship by consensus of the Governance Working Group, a Process SEP filed through the Model Context Protocol's SEP process, and a vote by Core Maintainers. Without the comment period, those same three steps apply to brand-new governance policy and to meaning-changing edits of governance docs, except the Governance document itself, which has its own amendment path.